**I build Shopify themes and I'm fairly new to Claude plugins. Is there one that covers the template language and also helps with accessibility?**

Yes. Liquid Skills is a plugin in the Claude marketplace, listed at claude.com/marketplace/plugins/liquid-skills, and it is aimed at Shopify themes. Its listing names three areas. The first is Liquid language fundamentals, which is the template language part of your question. The second is coding standards for CSS, JS and HTML. The third is WCAG accessibility patterns, which is the accessibility part. All three are described as applying to Shopify themes, so Liquid Skills is presented as a plugin for theme work specifically.